Take a Claude Managed Agents session whose previous turn has finished, and a Python application with a follow-up question to ask. If the application launches its tool-handling loop and plans to send the question later, the loop looks at the history, sees a turn that is over, and quits on the spot. This is the designed startup behavior of the reference custom tool loop, the async pattern for answering custom tool calls. The remedy is to have the `user.message` sent before the loop begins.